**Q: We keep local copies of memory files. With `anthropic_beta_memories`, how can we detect that a copy has gone stale without pulling the full text?**

Compare hashes using `content_sha256`. On each item returned by this Anthropic Terraform provider data source, that attribute is the lowercase hex SHA-256 digest, 64 characters long, of the UTF-8 `content` bytes. It is always populated regardless of `view`, so it is present even under `basic`, where `content` is `null`.

The server applies no normalization before hashing, which means a client can compute the same hash locally. That local hash works for staleness checks and also as the value for a `content_sha256` precondition on update.